The same `claude -p` script gives Olga a full record of delegated work on her laptop, but some of those messages are absent on an older build server. Before rewriting her parser, she should compare the server's Claude Code version with the minimums for subagent messages in `stream-json` output. A forked skill here means a skill that runs in a subagent.

* A forked skill that Claude starts with the Skill tool from the main conversation needs v2.1.86 or later for its `tool_use` and `tool_result` blocks. It needs v2.1.265 or later for its first `user` message and its text and thinking blocks.
* Messages of subagents that a forked skill spawns, and of forked skills started inside a subagent or another forked skill, need v2.1.275 or later.
* Messages of a forked skill started by passing `/<skill-name>` as the prompt need v2.1.287 or later.